**Five assumptions to correct before shipping extended thinking on Claude**

Extended thinking is the deprecated Claude API setting that gives a model such as Claude Opus 4.5 or Claude Haiku 4.5 a fixed thinking budget through `budget_tokens`. Each belief below is false.

**"I can prefill the reply and still get reasoning."** A prefilled response is served with thinking off, on models that accept prefill. Claude thinks at the start of each assistant turn that you don't prefill.

**"A final assistant turn with no thinking block will be rejected."** That turn has to start with a thinking block, but a request that breaks the rule is still served. The API turns thinking off for it, so inspect the response for thinking blocks instead of waiting for an error.

**"My other request fields work as before."** Only `auto` and `none` are available for `tool_choice`. `temperature`, `top_p` and `top_k` are limited for as long as thinking is on.

**"The budget has nothing to do with prompt caching."** A new `budget_tokens` value causes a miss on cached messages, and cached tools and system prompts can miss as well. In a Claude Sonnet 4.6 conversation with the breakpoint in the first message, two requests at 4,000 wrote and then read 1,370 tokens. A third at 8,000 read nothing and rewrote the 1,370.

**"An unneeded interleaving beta always breaks the request."** The `interleaved-thinking-2025-05-14` beta, which enables thinking between tool calls, is accepted on any model by the Claude API, Amazon Bedrock (`bedrock-mantle`), Claude Platform on AWS, and Claude Models on Google Cloud (Anthropic managed and Google managed). These platforms ignore it where it has no effect. Amazon Bedrock (`bedrock-runtime`) takes it in the request body's `anthropic_beta` array.